**Annotated Listing: The Opening Blocks of an Anthropic Terraform Configuration**

Three blocks connect Terraform to Claude Platform through the Anthropic Terraform provider, which is in beta. They go in a file named `main.tf`, created in an empty directory.

```hcl
terraform {
  required_providers {
    anthropic = {
      source = "anthropics/anthropic"
    }
  }
}

variable "organization_id" {
  type = string
}

provider "anthropic" {
  organization_id = var.organization_id
}
```

**The `terraform` block** names where the provider comes from. `terraform init` reads it and installs the provider from the Terraform Registry. Check the `source` string character by character: `anthropics/anthropic` is the one official address. Whatever provider gets installed runs with access to your Anthropic credentials, which means a provider fetched from some other address could read them.

**The `variable` block** declares a string input for the organization ID. That ID is shown on the Organization settings page of the Claude Console, and `ant auth status` prints it as well.

**The `provider` block** passes the variable to `organization_id`, which ties the configuration to a single Anthropic organization. On every plan, the provider compares the credentials against that organization and will not continue if they belong elsewhere.

Two tools must be on the machine before this file is useful: Terraform 1.11 or later, and the `ant` CLI. A third requirement depends on what gets added below these blocks. Claude Managed Agents resources, such as an agent or an environment, call for an organization with access to Claude Managed Agents, and that access is required only for those resources.